The statistical-analysis skill in Anthropic's Data Analyst plugin uses moving averages to smooth noise when identifying trends, and it shows two window lengths in Python. The 7-day average is good for daily data with weekly seasonality, meaning a pattern that repeats each week. The 28-day average smooths both weekly and monthly patterns.

```python
# 7-day moving average (good for daily data with weekly seasonality)
df['ma_7d'] = df['metric'].rolling(window=7, min_periods=1).mean()

# 28-day moving average (smooths weekly AND monthly patterns)
df['ma_28d'] = df['metric'].rolling(window=28, min_periods=1).mean()
```